Print statements have piled up around every Claude call in a library's book-recommendation kiosk. The volunteer who maintains the Python code added them to work out what the client was doing during a slow afternoon, and now has to remove them all again.

The Anthropic Python SDK (the `anthropic` package) has logging built in, and it is switched on from outside the program. Setting the environment variable `ANTHROPIC_LOG` to `debug` enables it, and `info` is the other accepted value:

```bash
ANTHROPIC_LOG=debug python kiosk.py
```

```bash
ANTHROPIC_LOG=info python kiosk.py
```

The SDK emits these logs through Python's standard `logging` module, the same module that many applications already use for their own messages. For the kiosk, this means the volunteer can delete the print statements, set `ANTHROPIC_LOG` while investigating a problem, and leave every `client.messages.create` call exactly as it was written.